**These SSH keys are for Claude Desktop, so I assumed they go in Desktop's device management policy. Is that correct?**

That assumption is natural, but it's mistaken. Claude Desktop's device management policy is separate from Claude Code's mobile device management (MDM) policy. For users signed in with a Claude account, Desktop ignores `sshConfigs`, `sshHostAllowlist` and `disableDesktopLocalSessions` when they are in its own device management policy, so keep them out of it.

They go in Claude Code's managed settings on each user's computer. That means Claude Code's MDM policy if the computer has one (`com.anthropic.claudecode` on macOS, `HKLM\SOFTWARE\Policies\ClaudeCode` on Windows), or otherwise the managed settings file, such as `/Library/Application Support/ClaudeCode/managed-settings.json` on macOS.